**Introspection credentials and logs in an MCP server**

Introspection credentials are a Model Context Protocol (MCP) server's own credentials at the authorization server, used to call the token introspection endpoint. Keep them separate from client credentials and don't use them in end-user flows. Credentials of every kind should also stay out of logs: remove `Authorization` headers, tokens, authorization codes, and secrets. Return generic errors to clients, and keep the details in the server's own logs.